**Compose install of an MCP tunnel: the `setup` service has no `environment` block. Does that mean it doesn't need the proxy?**

It still needs it; you create the key yourself. In the `docker-compose.yaml` of a Claude Enterprise MCP tunnel, two services take the HTTP forward proxy's address. `tunnel-client` comes with an `environment` key, so add the line there. `setup` lacks one, so add the key and then the line:

```yaml
environment:
  HTTPS_PROXY: http://proxy.example.corp:3128
```

The exception is an install where you deleted the `setup` service in order to use your own server certificate. There, `tunnel-client` is the only service to edit. Begin the address with `http://`, and don't add `HTTP_PROXY`.